**Why Claude may pause before booking a ride or a table**

A request for a ride, a restaurant booking, or music can lead Claude to list the fitting connectors (MCP servers that link it to apps) and hold off until the user picks one, and having one already connected doesn't prevent the pause. Three things let Claude go ahead without it: naming the connector, earlier use of it for that kind of request, or an instruction to use it. For other connected connectors Claude can proceed directly. The pause is Claude asking the user to choose a connector.